**Enabling compaction on the Claude API: does my client produce the summary, and is there anything in my own code I could get wrong?**

Your client doesn't write it. Compaction runs server-side: earlier context is summarized on Anthropic's side, and the summary is placed in a compaction block. The feature is intended for conversations likely to reach or exceed the context window limit.

Server-side does not mean hands-off, though. How your agent loop handles `response.content` is critical when compaction is in use, so check that part of the loop against compaction's requirements before relying on the feature. Bear its scope in mind too: compaction works inside one session, and carrying state across sessions is the job of memory.